People who want Claude to pause for approval before trying a new tool or visiting a new website have a permission mode for that in the unified Claude experience. Members of Enterprise plans get it by default everywhere except the Cowork side panel in Chrome. One exception matters when you rely on it, because any connector tool you marked **Always allow** may go ahead with no prompt. The mode is labeled **Manual** at the bottom of the message box on web and desktop.